**Q: Suppose I'm intaking a lawsuit with `/matter-intake` and nobody has sent a legal hold yet. What happens?**

When no hold has been issued and litigation is active or reasonably anticipated, the `/matter-intake` skill tells Claude to flag the gap urgently. The skill, part of the litigation-legal plugin in anthropics/claude-for-legal, also has Claude offer to run the plugin's hold command once intake is complete:

```
/litigation-legal:legal-hold [slug] --issue
```

Here `[slug]` is the matter's identifier, such as `acme-v-us-2026`. The command is offered to the user, and the timing is after intake completes, so the hold is not issued automatically in the middle of the questions.